A backend developer, Aisha, noticed something misbehaving in the Code tab of Claude Desktop. Out of curiosity she tried the same steps in her terminal with the standalone `claude` command, and the problem happened there too. She wants to know whether others have hit it and where to report it.

Problems that also reproduce in the standalone `claude` CLI belong on GitHub Issues for Claude Code, at https://github.com/anthropics/claude-code/issues. Aisha can search there for an existing report or file a new bug. That condition matters: GitHub Issues is the suggested route when the CLI shows the problem as well. Otherwise, Help → Get Support in the desktop app and the Claude support center at https://support.claude.com/ are available.

Before pasting log excerpts into a public issue, she should review them, since they can contain file paths and other details from her environment.